# Recipe cards: four spending questions for the cost endpoint

Each card uses `GET /v1/organizations/analytics/cost` from the Usage and Cost Analytics API (beta). The same endpoints and parameters serve Claude Console and Claude Enterprise organizations, so one integration covers both. An actor is the identity that made a request.

**Card 1: What does each person spend on Claude Code?** Send `products[]=claude_code&group_by[]=actor`.

**Card 2: Which products does each user spend on?** Combine `actor` with another dimension. Grouping `actor` or `actor_type` with other dimensions, on usage and cost alike, is one reason Claude Enterprise organizations leave the legacy reports. This Python call replaces `client.beta.organization.analytics.user_cost_report.list(...)`, whose rows were read as `row.actor.user_id` and `row.amount`.

```python
rows = client.beta.organization.analytics.cost.list(
    starting_at="2026-09-01T00:00:00Z",
    ending_at="2026-10-01T00:00:00Z",
    actor_types=["user_actor"],
    group_by=["actor", "product"],
    limit=100,
)
for row in rows:
    actor = row.group.actor
    if actor is not None and actor.type == "user_actor":
        print(actor.user_id, row.group.product, row.cost.amount)
```

**Card 3: What makes up each day's bill?** Ask for daily buckets over seven dimensions. Claude Enterprise organizations get `null` for `workspace_id`.

```python
rows = client.beta.organization.analytics.cost.list(
    starting_at="2026-09-01T00:00:00Z",
    ending_at="2026-09-08T00:00:00Z",
    time_bucket_width="1d",
    group_by=["workspace_id", "model", "service_tier", "context_window",
              "inference_geo", "cost_type", "token_type"],
    limit=1000,
)
for row in rows:
    print(row.starting_at, row.group.cost_type, row.cost.amount)
```

**Card 4: Which claude.ai projects cost the most?** A Claude Enterprise organization with access to project tags can break usage and cost down by claude.ai project and project tag.

**For any card,** `order_by` ranks rows by a chosen metric across the whole range, and `order_by=time&order=asc` puts time buckets in order.